A game studio producer wants tickets from one Jira Cloud project that are either assigned to him or reported by him, with the most recently updated first and ties settled by due date. His first attempt mixes the conditions together and comes back in an order he did not choose.

According to the JQL reference in the jira-api skill of claude-tag-plugins, JQL (Jira's query language) combines conditions with `AND`, `OR`, `NOT` and parentheses, and sorts with `ORDER BY <field> [ASC|DESC], <field> ...`. Parentheses group the either-or part, and several sort fields can follow one another, separated by commas, each with an optional direction.

Using `PROJ` as a placeholder project key:

```
project = PROJ AND (assignee = currentUser() OR reporter = currentUser())
ORDER BY updated DESC, due ASC
```